`stored_at` scheduling is the default for Security posture detection rules: unless a rule says otherwise, each run covers the Compliance API Activity Feed activities stored since that rule's last completed run. Here `stored_at` means the time when you stored the activity, and it is used in place of `created_at` because an activity can arrive late. Anthropic's sample queries leave the range out, so add it yourself to a query such as this one:

```sql
type == "org_security_control_attestation_updated"
AND action == "lapsed"
```